A high school computer science teacher is preparing a lesson in which students talk to Claude from Python. The `anthropic` package is installed on the lab machines and he has an API key, but he is unsure what the first lines of the starter file should be.

In the Anthropic SDK for Python, the library for reaching the Claude API from Python 3.10 or later, a program begins by creating a client, the object through which requests are made. He imports the `Anthropic` class from the `anthropic` package and instantiates it:

```python
import os
from anthropic import Anthropic

client = Anthropic(
    api_key=os.environ.get("ANTHROPIC_API_KEY"),
)
```

Here `api_key` is filled from the `ANTHROPIC_API_KEY` environment variable. That is the default, so the argument can be left out. The resulting `client` is what students later call, for example with `client.messages.create()`.